**Q: Email agent demo, two browser windows open. State changes in one. Does the other need to poll or refresh?**

Not under the proposed design. The UI State and Components Specification for the email agent in anthropics/claude-agent-sdk-demos says that changes to UI state propagate immediately to all connected clients. UI state is the stored, structured data, such as tasks or packages, that the chat interface displays.

The transport is WebSocket. Updates are broadcast over it to every connected client, and the React components that render a piece of state automatically re-render when that state changes. So if a listener records a new event in `meeting_calendar`, each connected window showing that state is meant to update in real time.